A research supervisor wants her team to look at every search before Claude sends it, but most of them dismissed the pop-up permanently in their first week. In Claude for Government, users who see an approval prompt can choose **Always allow** for most tools, which suppresses that prompt for them going forward.

An administrator can override that choice tool by tool with a sub-setting. **Require approval for each search** is on the **Web search** card, **Require approval for each fetch** is on the **Web fetch** card, and **Require approval for each command** is on the **Shell commands** card. Turning one on stops **Always allow** from suppressing that tool's prompts.

The supervisor asks her administrator for the search sub-setting alone. In Chat on Claude Desktop versions earlier than 2.110.0, every shell command prompts regardless of these choices.